Can a self-hosted Claude Managed Agents server with `store.backend: postgres` run with no encryption key? Not on Docker Compose, not with `git.allowed_hostnames` configured, not while it keeps OAuth credentials with no secret manager, and not against a database that had a key at any point. In those four cases `store.allow_unencrypted_credentials` gives no exemption, and `store.credentials_encryption_key` must be set. Treat the key as irreplaceable: once the last copy is gone or has been overwritten, whatever credentials it encrypted are gone with it.